A market-research agency codes thousands of open-ended survey answers against one long, unchanging codebook. It already submits the jobs through the Batch API for the discount. The finance spreadsheet has an either-or switch, on the assumption that reusing the codebook cheaply means giving the batch discount up.

That switch is wrong for Claude. Prompt caching, which stores a prompt prefix marked with `cache_control` for reuse, is priced through multipliers on the base input price: 1.25x for 5-minute writes, 2x for 1-hour writes, and a read multiplier of 0.025x, 0.05x or 0.1x depending on the model. These multipliers stack with other pricing modifiers and do not replace them. The Batch API discount, long context pricing and data residency are all such modifiers. The spreadsheet should apply the cache multiplier together with every modifier in effect for the request.